**`MCP_GITHUB_TOKEN` and PAT authentication**

`MCP_GITHUB_TOKEN` is the secret used when a GitHub Actions workflow logs in to the MCP Registry (in preview) with a personal access token (PAT). The job has only the `contents: read` permission. The token should come from a protected GitHub Environment restricted to the default branch / release tags, not from a plain repository secret. OIDC is the recommended method over PAT.

```yaml
environment: mcp-registry-publish
permissions:
  contents: read
```

```yaml
- name: Authenticate to MCP Registry
  run: ./mcp-publisher login github --token ${{ secrets.MCP_GITHUB_TOKEN }}
```